**Same situation, two different errors**

*I reuse a user profile that's already linked, the person approving has no say over that organization, and I assumed I'd always see `user_profile_already_linked`. One attempt gave `access_denied`. Which is right?*

Both are possible in Claude Platform OAuth linked billing (beta). When the profile you send is linked to a Claude organization that the person can't approve for, the approval page may have no organization to offer. Clicking the button back to your app then sends `error=access_denied` with the description `the user declined the request`. You might get `user_profile_already_linked` instead. Write your handler to accept either outcome, and ask the person which Claude account they signed in with. No connection is made in either case.